Diego has inherited a Netlify project from a colleague who left. General overviews do not help him much; he needs to wire up the database layer, understand the code that runs before requests reach pages, and work out how the site gets cached and shipped. He asks whether a Claude Code add-on goes down to that level.

The Netlify Skills plugin for Claude Code does, according to its marketplace listing, which names these practical details among those its skills cover:

- Drizzle ORM setup for Netlify DB, the platform's managed Postgres
- edge function middleware with the Deno runtime
- CDN cache control
- image transformation URLs
- `netlify.toml` configuration
- deployment workflows

After installing Netlify Skills, Diego asks Claude about each item in turn, and the skill for that feature is loaded when relevant.